A podcast production startup is forecasting its monthly Claude API spend. Claude looks through a 250-tool catalog several times per session, so the spreadsheet has a row for "fee per lookup." The developer keeps inspecting responses for a counter to fill it and finds none.

The row can be deleted. The tool search tool isn't metered as a separate server tool, and the response's `usage.server_tool_use` object has no tool search field. A missing count there is expected.

The cost shows up in tokens. When a search discovers a deferred tool (one marked `defer_loading: true`), its definition is loaded into context and counts as input tokens, just like any other tool definition. The forecast should therefore rest on input token usage. Searches that load more definitions, or longer ones, add more input tokens.